A policy analyst wants to strike a whole paragraph from a Word draft as a visible revision, not merely empty it of words. Anthropic's docx skill explains that the paragraph mark has to be deleted as well. In Word XML that looks like this:

```xml
<w:pPr><w:rPr><w:del w:id=".." w:author=".." w:date=".."/></w:rPr></w:pPr>
```

A deleted paragraph mark means "merge this paragraph into the next". Removing a paragraph outright therefore takes two things: that deleted mark, plus a `<w:del>` tracked-deletion wrapper around every run (`<w:r>`) in the paragraph. Placement matters too. The `<w:del/>` must come before the other children of the `rPr` element, because their order is enforced by the schema.